Mapping engagement and contact data onto CRM or app entities is the last step of one Contact Center web lifecycle in the Zoom plugin for Claude. To get there, the integration loads an iframe, listens for the `message` events that the iframe sends, and answers three kinds of request: init, search and control. The plugin's "Web Lifecycle and Event Model" reference names this sequence the Smart Embed Runtime.